**My boss asked me to put together a weekly dashboard for our AI pilot and honestly I don't know what belongs on it. Any pointers?**

Anthropic's Enterprise AI Transformation Guide gives a weekly dashboard three jobs. It should highlight adoption trends, and the guide's example is showing that customer service adoption grew week-over-week. It should identify user segments that are struggling with the tool. And it should flag any quality issues. In the review cadence that the guide suggests, these dashboards belong to regular stakeholder reviews, whose purpose is to translate raw metrics into actionable insights. Longer trend analysis and strategic recommendations are handled separately, in monthly business reviews and quarterly executive briefings.